# Incident notes: two failed attaches on a Google Cloud Storage bucket

**Context.** A platform team used the Admin API to attach its Google Cloud Storage bucket to a second Claude Platform workspace. The bucket is customer-owned storage for Enterprise Frontier Safeguards, a beta feature. The request named the bucket in both `safeguards_storage` and `transcripts_storage`.

**First failure.** The attach returned a 400 error, abridged here:

```json
{
  "error": {
    "details": {
      "error_code": "storage_verification_failed",
      "failed_checks": [{ "check": "encryption" }]
    }
  }
}
```

**Cause.** A colleague had replaced the bucket's default encryption key. The setup file sets that key and it isn't meant to be changed. Anthropic verifies on each attach, not only the first, that the default key is the one in place when the bucket was activated.

**Fix.** The team applied the setup again from the original folder with the original values, after confirming that the plan destroyed nothing. The replacement key stayed enabled, because objects written under it are still encrypted with it. The team then resent the attach request.

**Second failure.** This time a different check refused the bucket in `transcripts_storage`, so nothing was attached. The team sent the same request without that field. Anthropic accepted it, which attached `safeguards_storage` alone, and the team went on to fix what the failed check's `message` described.

**Open item.** The colleague still wants a different key. That request goes to the Anthropic account team, as it would have if the key couldn't be set back. Until the team has made that contact, nobody registers a new bucket with a new name or applies a new setup file from a new empty folder.